**Decision guide: a single agent or a multi-agent system?**

Anthropic's guide "Building effective AI agents" spans both ends of this choice. It treats single-agent systems that handle focused tasks and multi-agent architectures aimed at complex, multi-domain challenges. It supports the decision with use cases from real industries, architectural patterns and their trade-offs, and decision frameworks. The questions below draw on its closing advice.

**What does the organization's situation allow?** The guide describes its patterns and frameworks as a solid foundation and says that the actual implementation hinges on local factors. Ask how much risk the organization tolerates, which resource constraints it faces, and how prepared it is for autonomous systems.

**Can the choice change later?** Business requirements evolve. Anthropic's position is that the organization that can win is one that moves rapidly between simple and complex approaches as that happens.

**What holds regardless of the answer?** Whether the deployment is a lone customer service agent or an orchestrated set of research agents, the guide says the "North Star" must be the same:

- modular designs
- comprehensive observability
- clear success metrics tied directly to business outcomes

**Where does building start?** For either design, the guide directs builders to the Claude Developer Platform, which offers models, tools and technical documentation. That material includes API documentation, implementation guides and techniques for prompt engineering. Agent Skills is the guide's recommendation for learning how to supply agents with specialized knowledge, workflows and tool integrations.